**Q: My browser automation hands me the download's final URL. I was going to pass it straight to Claude and derive the local filename from it. It's just a URL, right?**

Treat it as untrusted. In the browser use tool (`browser_toolset_20260801`), the `url` on a download entry in `browser_state` is supplied by the remote server, and the API renders it into text Claude reads. After redirects, such URLs frequently include signed credentials in the query string.

Before reporting it, remove any query parameters you don't want entering Claude's context, and sanitize what remains. Your filename plan needs the same care: sanitize the URL before any part of it goes into a filesystem path.